**Leaving desktop actions unwritten is allowed**

An action that your desktop driver has no method for goes to the Claude API marked as disabled, while each action you did write is enabled by default. A driver can thus cover only part of the computer use tool's 17 tools. The suggested starting point is a partner's driver, and a minimal, non-production example that controls a desktop over VNC is in claude-quickstarts under `computer-toolset`, in Python and TypeScript. In either SDK, a driver subclasses the beta class `BetaAbstractComputerToolset20260801`, one method per tool.